`SpendLimitAutoRaise` is the object in the Claude platform's organization API that represents an automatic raise on a Claude Enterprise member's per-user spend limit. It is set when the member's spend-limit increase request is approved automatically. The raise has an `expires_at` value, and Anthropic reverts the limit some time after that moment, unless the limit is set to a different amount first.